**Data and model traffic in self-hosted Claude Managed Agents**

Self-hosted Claude Managed Agents, at its November 12, 2026 launch, treated stored data and model requests differently. Three things were stored on the customer's infrastructure: agents, sessions, and session history. Model requests still left the server for a model provider. The customer could choose that provider, and Anthropic was the default when no other was chosen.